Dele looks after developer tooling and has been handed an unfamiliar MCP server to evaluate. He wants to know precisely what will execute on his laptop before he adds it, and his habit is to read through the server's published definition line by line.

The MCP Inspector presents that information when he imports the server's MCP Registry `server.json` through **Add Servers** on the Servers screen. Before anything is saved, the import shows a launch preview containing the exact command that the Inspector will run and the value of every environment variable that it sets.

Some variables get extra scrutiny because they change what the command actually runs. `NODE_OPTIONS` and `npm_config_registry` are two examples. The Inspector flags such variables as runtime control, and Dele must confirm them before the server can be added.